Claude can only adjust its output to a setting it is able to see. On the Claude API, the per-response cap `max_tokens` is hidden from the model, so a smaller value leaves it writing as before until it is cut off, and the discarded turn still appears on the bill. Fewer generated tokens usually come from a different setting, one the model can see: a lower effort level, which governs thinking, tool calling, and self-verification.